The Tahoe Lead Removal Project built its research foundation with Claude in weeks, according to Anthropic's case study on the group's campaign to remove lead cables from Lake Tahoe. The case study says that analyzing the historical Bell Systems documents and preparing comprehensive permit applications would have taken months if done manually, and that hiring professionals for the work would have been prohibitively expensive.